**A subagent's reply extends the current turn**

With a script still open and the agent waiting, a subagent answers. The wait is over, and once the agent reads the reply the existing turn goes on, since a turn runs until the last script is no longer open or a stop ends it. A follow-up from the primary thread or a notice that a workflow run ended works the same way, and so does a message from you. Claude Managed Agents with async tools (beta) treats the first three as messages from inside the session.